Does a row reading `contained` with a passing scan vouch for the whole plugin? A developer building an internal catalog of Claude plugins for a school district shows a green badge on that basis.

The badge has two blind spots in the Plugins API for Claude Enterprise organizations. First, a plugin's `reach` (how far a version reaches on members' machines and beyond) and `content_scan` (the scan result) describe only the served version, the one members receive. When `latest_version_id` differs from `served_version_id`, a newer version exists that is not served. List the plugin's versions to check it:

```
GET /v1/organizations/plugins/{plugin_id}/versions
```

Second, `reach` is a stored value. The server normally works it out when a version is stored, under the rules of that time, so the value for an older version can understate its reach. The request needs an Enterprise Admin API key, and `read:plugins` is accepted.